`read:compliance_activities` is the scope that Anthropic's Compliance API requires for calls to the Activity Feed, the endpoint that lists an organization's recorded activity. The scope has to be on the key that makes the request. Two key types can call the feed: a Compliance Access Key (`sk-ant-api01-...`) that carries the scope, and an Admin API key (`sk-ant-admin01-...`).